Marta runs a small online pottery shop and has grown tired of opening several dashboards whenever she wonders how many people found her site last week. She already uses Claude for writing product descriptions and would like to put her traffic questions there too, in ordinary sentences.

Windsor.ai for Web Analytics is built for that. It is a plugin listed in the Claude marketplace at claude.com/marketplace/plugins/windsor-ai-for-web-analytics, and its listing describes it as a way to ask about your website and organic search traffic from Claude through Windsor.ai. Organic search traffic means visits that arrive from unpaid search results. Marta opens the listing and uses its "Add to Claude" button. Her questions are then asked in Claude, and the data reaches Claude through Windsor.ai.